**We're split between calling the Claude API directly and going through Claude Platform on AWS. Does one of them give us different access to the built-in agent tools?**

Both list the same availability. On the Claude API and on Claude Platform on AWS, the agent toolset (the built-in tools of Claude Managed Agents, such as `bash`, `read`, `write`, `web_fetch` and `web_search`) is offered through the Managed Agents API, its status is beta, and it covers all models. Take care not to confuse Claude Platform on AWS with Amazon Bedrock, which is a separate platform with a limitation of its own: Managed Agents is in beta there for all models too, but without the web fetch and web search tools.